Having found a token that no machine uses and no administrator can explain, the operations team at a coffee-subscription business plans to revoke it and go back to normal work.

Revoking doesn't end the matter. On a Claude Enterprise MCP tunnel, an unknown certificate or token means responding to a compromised tunnel, which is archived and replaced, whether or not the item was revoked.

The Owner normally does revoke it. One exception rules out revoking certificates: an extra certificate authority (CA) case holds (such as an unfinished replacement, a lost CA or a return to the old CA), a running proxy might still serve that CA, and its fingerprint isn't recorded. The Owner then revokes no certificate, contacts the Anthropic account team and still checks the tokens. Archiving is permanent, and connectors are added again afterward with new URLs.